Endpoint health is the monitoring panel on the claude.ai settings page for Inference hooks, the Claude Enterprise feature that holds prompts and tool calls until your AI security server returns an allow or deny verdict. The panel works on a best-effort basis. If Anthropic can't read the counters behind it, it reports no error of its own and shows zero failures and no errors. A quiet panel is therefore not proof that your server is working.